A regulatory affairs specialist at a diagnostics maker finds that a new test is scientifically on track while the documents for regulators lag behind, draft after draft. He asks whether any diagnostics company uses AI for that writing. Cepheid, a Danaher company, does, according to a testimonial on Anthropic's Claude for Life Science Teams page. Cepheid is using Claude to accelerate how its assay development team "drafts and refines regulatory documentation for diagnostics in development." The testimonial says this benefits more patients "by moving faster than a traditional release cycle." The use described covers both first drafts and later refinement, and it concerns diagnostics still in development. The testimonial adds that partnerships like the one with Anthropic help Danaher and its operating companies "accelerate ideas to impact."